**The opening paragraph shows up twice**

Users of Sofia's chat interface report that some streamed answers begin, break off and then repeat their opening lines. Her app uses the `fallbacks` request param for refusals together with `betaAutoResumeMiddleware`, the Anthropic TypeScript SDK's beta middleware that resumes turns that stop early.

With auto-resume on, a fallback model starts the text again instead of continuing it. Text that arrived before a `fallback` block can therefore be repeated after that block.

The fix belongs in the display. When the `fallback` block arrives, Sofia clears the reply's displayed text since the last tool result. Her stream handler listened only to the `text` event, which does not include that block, so she adds a listener for `contentBlock`, the event fired when a content block finishes streaming.

She does not trim the duplicate from the stored conversation. The history must be sent back unchanged.